**`https://api.anthropic.com/v1/files` with curl**

`https://api.anthropic.com/v1/files` is the address for uploading a file directly to the Claude API. The curl command sends three headers and one form part:

```bash
curl https://api.anthropic.com/v1/files \
    -H 'Content-Type: multipart/form-data' \
    -H 'anthropic-version: 2026-10-21' \
    -H "Authorization: Bearer $ANTHROPIC_API_KEY" \
    -F 'file=@/path/to/file'
```

The headers declare the multipart content type, give the version `2026-10-21`, and pass the API key as a bearer token. The `-F` option attaches the local file under the form name `file`, and `/path/to/file` should be replaced with the real path.